**Stopping content before Claude sees it**

Some content should never reach Claude in the first place, and a retention window cannot help with that, because retention only governs content after the fact. An organization rolling out Claude Enterprise can instead have each prompt checked up front: a server run by its security team, or that team's vendor, allows or denies the prompt before any answer is produced. The check covers prompts from Claude chat, Cowork and Claude Code. This feature is called inference hooks, and it is a proposal worth raising when the retention window is discussed with the data-governance policy's owner.